A data analyst asks Claude in Slack to run a `curl` fetch against a weather data host, and the request never goes through. His admin wants to know which settings could open it.

Claude Tag does channel work in an isolated sandbox. A network request from it, such as an API call, a `curl` fetch, or a package install, needs its host allowed by one of three allow layers:

- **A domain entry**: a hostname in a bundle (a named set of access) that applies to the channel. No credential is attached.
- **A connector**: requests matching its allowed websites carry its credential, unless a domain entry takes priority, as one can over a federated connection.
- **The channel's environment**: the compute configuration for its sessions, which has its own network access setting. No credential is attached.

A keyless weather host suits a domain entry; one requiring a key belongs in a connector.